**I'm planning a long unattended `/goal` run in Claude Code. Which failures would drop the goal completely, as opposed to just delaying it?**

Claude Code clears a goal, the completion condition set with `/goal`, when a turn fails on something you have to fix yourself. Such failures include:

* a credit balance that has been exhausted
* a context overflow that auto-compaction couldn't clear
* a model that isn't available

When Claude Code manages its own credentials, an authentication failure or a disk too full to renew your claude.ai login clears the goal as well. In each case you see a warning starting with `Goal cleared after an unrecoverable error` that names the cause. Fix it and run `/goal <condition>` again. Errors that don't need a fix from you leave the goal set.